`aws/token-generator-for-aws-external-anthropic-python` is one of three GitHub repositories in which AWS publishes libraries for generating short-term API keys for Claude Platform on AWS. The other two are `aws/token-generator-for-aws-external-anthropic-js` for JavaScript and `aws/token-generator-for-aws-external-anthropic-java` for Java. All three behave alike: the library picks up your AWS credentials through the standard provider chain and returns a time-limited token, which you send as `Authorization: Bearer <token>`. Each repository's README covers installation and the full configuration options.